**Decision Guide: Is the Anthropic Terraform Provider Right for Your Team?**

Four questions help a team judge whether to adopt the Anthropic Terraform provider.

*Do you already review infrastructure before changing it?* The provider manages Claude Platform resources as code. A change to one of them travels through the same review, plan, and apply workflow that the rest of your infrastructure uses, which suits a team that wants Claude Platform handled the same way.

*Can you meet the prerequisites?* You need Terraform 1.11 or later and the `ant` CLI, the command-line tool that handles sign-in. If the plan includes Managed Agents resources, such as agents and the environments where their tools run, your organization must also have access to Claude Managed Agents.

*Can you work with a beta?* The provider is in beta, and both its resource types and their arguments can change during that period. The way to control the timing is to commit your Terraform lock file, so that you decide when to adopt those changes.

*Does your workflow destroy resources often?* Deletion protection is enabled by default. Running `terraform destroy` against protected resources stops with an error. A team that creates short-lived setups should plan for a longer teardown: add `deletion_protection = false` to each resource block, run `terraform apply` so the setting takes effect, and only then run `terraform destroy`.

A team that answers yes to the first three questions, and accepts the extra teardown step in the fourth, can begin with a small configuration of one environment and one agent.